Threshold compaction (beta), which has the Claude API summarize older context at a token threshold, carries eligible status for zero data retention (ZDR). The eligibility comes with an exception, in that restrictions apply to Covered Models. As for how data moves, the results of server-side compaction are returned in the API response and round-tripped through it statelessly.